**How far back can I backfill Claude Enterprise usage data? I'd like a two-year adoption chart for my leadership team.**

A chart reaching back two years may not be possible, because the Claude Enterprise Analytics API has a fixed floor: data exists only for dates on or after January 1, 2026. This API reports organization-wide engagement, adoption, and cost data across Claude products for Claude Enterprise organizations, and its endpoints live under `https://api.anthropic.com/v1/organizations/analytics/`. Set the start of your backfill job to 2026-01-01 or later, and begin the chart's time axis there. Days in 2025 and before are outside what this API offers.